**Filling in an internal model inventory. Need launch, deprecation and end-of-life dates for Claude Opus 4.5.**

Here are the three entries for Claude Opus 4.5:

| Milestone | Date |
| :---- | :---- |
| Released | November 24, 2025 |
| Deprecated | November 23, 2026 |
| Retires | January 22, 2027 |

Keep the second and third rows as separate columns in your inventory, because they mean different things. Deprecation marks the model as still functional but no longer recommended, while retirement is the later, end-of-life milestone. About two months separate them. If your inventory has a successor field, the recommended replacement for Claude Opus 4.5 is Claude Opus 5.6.